**We already have chat working in our Zoom Video SDK web app. Am I right that sending files goes through the same chat client?**

Yes. The Zoom plugin's Video SDK for Web reference in anthropics/knowledge-work-plugins shows file sharing on the chat client returned by `client.getChatClient()`, using its `sendFile` method. The second argument is the receiver ID. Passing 0 sends the file to everyone in the session, and passing a participant's `userId` sends it to that one user.

```javascript
const chatClient = client.getChatClient();

// Send file to everyone (receiverId = 0)
await chatClient.sendFile(file, 0);

// Send file to specific user
await chatClient.sendFile(file, userId);
```

Both cases use the same method, so the receiver ID alone decides whether the file goes to the whole session or to a single participant.